**Q: Am I right that the Customer Support plugin in anthropics/knowledge-work-plugins only works with the servers that come set up in its `.mcp.json`?**

No. The plugin's `CONNECTORS.md` calls plugins "tool-agnostic," meaning that they describe workflows in terms of categories, such as support platform, CRM and chat, rather than specific products. The `.mcp.json` file pre-configures specific MCP servers, but according to `CONNECTORS.md` any MCP server in the same category works. Take the CRM category: HubSpot is the included server, and Salesforce and Pipedrive are named as other options. The pre-configured servers are therefore particular picks within each category, while the workflows themselves refer to the category through a placeholder such as `~~CRM`.